**A coworker and I both updated the system prompt of an agent in Claude Managed Agents at about the same moment. Both calls succeeded, but my text is gone. Why was there no error?**

That is what happens when the update omits `version`. Without it, `POST /v1/agents/{id}` applies unconditionally, and the most recent update silently replaces any concurrent one. Neither caller receives an error.

The unconditional mode fits hand-rolled sync loops in which the loop owns the agent, for example a CI script that pushes checked-in agent definitions with `agents.update()`. For people editing interactively, supply the agent's current `version` instead. A mismatch then returns a 409, and you re-read the agent and retry.